**How much analyst labor does eSentire's automated investigation work add up to?**

It comes to 468,000 hours of equivalent expert effort over 12 months, according to Anthropic's eSentire case study. In that period eSentire's Atlas platform, which runs threat investigations on Claude Opus 4.6, executed more than 5 million tool calls, the individual steps such as a threat intelligence query that the agent takes while working a case. The case study estimates that each call averages roughly 5 minutes of analyst work. The hours figure is an equivalence, describing the expert effort that those automated calls represent.